A piano teacher is nervous about something half-finished appearing online under his name before he has read it. He wants to look first and decide afterwards.

Instant Website by WeInc, a plugin in the Claude marketplace that builds a business website from a description, works in that order. Once the site is made, a private preview appears straight away in the chat, and nothing goes public until the user says yes. The teacher can read the preview and hold off as long as he is unsure. When he does say yes, WeInc's listing states that the site goes live on its own weinc.app address in seconds, under 9, and Claude tells him how long it took.